In what order does a first end-to-end program handle its pieces when it is built on Claude Managed Agents? Streaming is the final step, and it is preceded by a session. Before the session, the code deals with an environment, and before that with an agent. This agent, environment, session, stream sequence is the minimal code path that the Claude Managed Agents quickstart walks through.